**Our skills already live in a GitHub repo. Can a Managed Agents agent pick them up from there?**

Yes. Managed Agents offers two ways to give an agent Agent Skills, the packages of instructions, metadata, and optional resources that Claude uses when relevant. One is to load the skills from a GitHub repository mounted on the session, which matches your situation. The other is to attach the skills in the agent's `skills` array. The two options sit at different levels: the `skills` array belongs to the agent, while the repository is mounted on the session. The Messages API works differently, listing Skills in `container.skills` alongside the code execution tool.